**Quickest way to tell if a Claude API memory version has been redacted?**

Check `redacted_at`. It is a field of the `BetaManagedAgentsMemoryVersion` object, which in the Claude API's beta memory stores represents one entry in a memory's history. In Anthropic's example response it holds a timestamp:

```json
"redacted_at": "2019-12-27T18:11:19.117Z"
```

The outcome of the request won't tell you, because retrieving a redacted version succeeds. A redacted version also comes back with `content`, `path`, `content_size_bytes` and `content_sha256` set to `null`, but `redacted_at` is the field Anthropic says to check for redaction status.